Reading a response for a meal-kit service's assistant, a developer spots two calls with IDs and politely acknowledges both: an "ok" for the lookup, and real data for the recipe swap. The Claude API rejects the follow-up request.

The first call is a `server_tool_use` block with a `srvtoolu_...` ID. It belongs to the tool search tool, which runs on Anthropic's servers, and its outcome is already in the response as `tool_search_tool_result`. A request containing a `tool_result` for that ID is rejected. The second call is a `tool_use` block with a `toolu_...` ID, for the discovered tool that `claude-sonnet-5-5` chose. Only that one gets an answer, placed in a user message after the unchanged assistant content:

```json
{
  "role": "user",
  "content": [
    {
      "type": "tool_result",
      "tool_use_id": "toolu_01XYZ789",
      "content": [{ "type": "text", "text": "Recipe swapped." }]
    }
  ]
}
```

The same `tools` array accompanies the request.